# How to set up a Claude Security project

Claude Security, Claude's vulnerability scanning capability, is in beta for users on Enterprise plans. These steps take a team from an empty project to ongoing scanning.

**1. Create the project and connect code.** One project accepts up to eight repositories. They can come from GitHub or from other Git providers.

**2. Let the Deep Scan establish a baseline.** Once the repositories are connected, Claude reads through them, writes a threat model for the project, and runs a deep baseline scan.

**3. Supply what the code can't show.** Some facts that matter for security are not visible in source files. Tell Claude three kinds of things:

- how the code is deployed
- who can reach it
- which risks your team has already accepted

The project stores this context in its threat model. Claude consults the threat model when it decides whether to flag an issue and when it rates one.

**4. Share the project.** Each project can be shared with one of three roles: Full, Triage, or View. Admins have separate controls through RBAC (role-based access control), where they decide who can create projects and who can view, triage, or manage all projects.

**5. Watch for new findings.** Continuous Scanning covers the code that arrives later. When new commits land, Claude Security runs an efficient scan and surfaces any new findings so that they can be remediated quickly. The Deep Scan provides the baseline, and these efficient scans follow the commits.